The Dynatrace plugin for Claude Code pairs two components: Dynatrace Skills and the Dynatrace MCP server. The MCP server is the part that supplies live access to the Dynatrace platform. Used alongside each other, the skills and the server let a user query their Dynatrace environment while staying inside Claude Code.